Code Modernization, a Claude marketplace plugin for guided modernization of legacy codebases, includes four features besides its upgrade, rewrite or rebuild of the code. They are security hardening, a one-page report, specialist agents and a live progress pane. The live progress pane is optional, and the plugin's listing on claude.com marks it as early access.